To tell one MCP-served Agent Skill from another, a host application looks at the skill's URI when a single server is involved, and at the server identity together with the URI when several servers are connected. The human-readable `name` field, for example `refunds`, plays no part in identification and serves only as a label. This rule comes from the MCP Skills Extension as accepted in SEP-2640 (Final status, created 2026-04-23).